**Just got an email saying an agent was flagged. What do I click?**

*First week as administrator for our self-hosted Claude Managed Agents. I'd like to avoid poking around blindly.*

Click **Review flagged agent** in that email. It takes you to the agent's findings from risk detection. A second route needs no email at all: go to the **Risk detection** page and select the risk there. Either way, you'll see the findings organized by session. From that view, expand a finding to read what the agent did, the transcript evidence behind it, and the fix that is recommended.